**Q: Which fields must the `shared` block have in a `k12-lesson-plan-creation` `lesson.json`, and what can my own keys hold?**

The `shared` block, the file's content registry, always carries five lesson identity fields: `grade`, `subject`, `duration`, `standard_code` and `standard_text`. Three more are added when they apply: `curriculum`, `prerequisite_standard` and `smps[]`. Beyond those, the author picks the key names, for example `p1` for a problem or `prices_table` for a data set. Such a key's value can take four forms: a string, a single block, a list of blocks, or a faceted object that holds separate teacher, student and stimulus parts:

```
{teacher: …, student: …, stimulus: [blocks]}
```